A bike-share operator is moving its maintenance dispatcher to Managed Agents on the Claude API. The earlier version had a hand-written cycle: send a request, run `flag_broken_dock`, send the outcome back, repeat. The Python developer assumes that this cycle has to be ported, or that an SDK helper will take it over.

Neither is needed, because in Managed Agents the session itself runs the agent loop. The developer's side has a narrower job: executing its own functions when the session makes custom tool calls. The Python SDK's session tool runner does that job, as do the ones in the TypeScript and Go SDKs.

The split differs from the Messages API tool runner, which handles the agentic loop and conversation state within the SDK. The session tool runner is in beta, supports all models, and is listed for the Claude API and Claude Platform on AWS.